Phase 9 of "Skill 3: Optimization Function Selection" is titled Communication Strategy. The skill belongs to the scientific-problem-selection material of the bio-research plugin, which lives in Anthropic's knowledge-work-plugins repository on GitHub. Once a scientist has chosen an evaluation framework for a project (such as basic science, technology or application), Phase 9 explains how to lead with that framework in four settings: talks, papers, grants, and conversations with a principal investigator (PI) or committee.